A `dynamic "file"` block lets the `anthropic_beta_skill` resource publish every file in a directory as a Claude skill. The Anthropic Terraform provider's documentation shows it with `for_each = fileset(path.module, "runbooks/**")`, where `runbooks` is the example directory. Each generated block sets `path` to `file.value` and `source` to that file's location on disk. The directory's name must match the `name` in its `SKILL.md`.

```terraform
resource "anthropic_beta_skill" "from_directory" {
  dynamic "file" {
    for_each = fileset(path.module, "runbooks/**")
    content {
      path   = file.value
      source = "${path.module}/${file.value}"
    }
  }
}
```